Rosa, a freelance consultant, runs the first cells of her notebook for Anthropic's claude-cookbooks repository and sees pages of install logs from several separate pip commands. Her key is set inline, and the model name is typed into every request.

The repository's cookbook-audit skill, a review rubric for Cookbook notebooks, lists these as its four setup anti-patterns: noisy pip install output without `%%capture`, multiple separate pip install commands, hardcoding model names throughout instead of using a MODEL constant, and setting a key this way instead of using dotenv:

```python
os.environ["API_KEY"] = "your_key"
```

The skill wants a clean setup with grouped installs, dotenv and constants. Rosa groups her installs, suppresses their logs with `%%capture`, defines `MODEL` as a constant at the top, and replaces the inline key with:

```python
dotenv.load_dotenv()
```